# Questions Maven users ask about Anthropic Java SDK artifacts

**What goes in the `pom.xml` to call the Claude API from Java?**
The core library of the Anthropic Java SDK, declared with group `com.anthropic`, artifact `anthropic-java` and version `3.27.0`.

**Does that one artifact contain everything?**
No. Two kinds of functionality are packaged separately as add-ons: the integrations for cloud platforms and the client-side MCP helpers. Each add-on is an artifact of its own.

**Can an add-on replace the core library?**
It cannot. `AnthropicOkHttpClient`, the class used to create a client, comes from `anthropic-java`, so an add-on is always declared next to it.

**Which version should the add-on have?**
The one the core library has. A project that wants the client-side MCP helpers, whose artifact is `anthropic-java-mcp`, declares this pair:

```xml
<dependency>
    <groupId>com.anthropic</groupId>
    <artifactId>anthropic-java</artifactId>
    <version>3.27.0</version>
</dependency>
<dependency>
    <groupId>com.anthropic</groupId>
    <artifactId>anthropic-java-mcp</artifactId>
    <version>3.27.0</version>
</dependency>
```

For a cloud platform add-on, the second `artifactId` is swapped for that platform's artifact name.

**What JDK does the project need?**
Java 8 or any later release is enough for `anthropic-java`, and the API calls are written the same way on all supported JDKs. That figure describes the core library. Before adding `anthropic-java-mcp`, check the Java version that the client-side MCP helpers require, which is given in Anthropic's guide to those helpers.